# Design note: the request path to Claude apps gateway on GKE

**Scope.** This note follows a request from a developer's Claude Code client to a Claude apps gateway pod on Google Kubernetes Engine (GKE). The gateway signs users in over OIDC and forwards model requests to Google Cloud's Agent Platform. The layout is a working example to adapt rather than a supported production deployment.

**Kubernetes objects.** Three standard objects carry the gateway: a Deployment, a Service, and an internal Ingress whose class is `gce-internal`. The Deployment sets `serviceAccountName: gateway`, receives its secrets at `/secrets` through the Secret Manager CSI driver, and aims its readiness probe at `GET /readyz`.

**Network prerequisites.** An internal Ingress depends on a proxy-only subnet on the VPC, in the region of the deployment. A firewall rule must also let traffic from that subnet reach port `8080` on the gateway pods. Both are created separately, following Google's internal Ingress guide.

**Timeout.** The load balancer backend service behind GKE Ingress has a default timeout of 30 seconds, and long streaming responses are cut off when it expires. The design therefore attaches a BackendConfig with a raised `timeoutSec` to the gateway Service. Cloud Run, the alternative compute track, has the same kind of limit at a default of 300 seconds, which `--timeout=3600` on the deploy command raises.

**Client side.** A healthy gateway is still unreachable from Claude Code's `/login` until developer machines know its URL. The rollout ends by using MDM to deploy the full managed settings snippet to every device. That snippet carries `forceLoginMethod`, `forceLoginGatewayUrl`, and the `parentSettingsBehavior: "merge"` opt-in.